"Our tools are already async, so we're covered," writes a developer on a language-learning app's planning ticket. The Python backend uses the async client, marks its pronunciation-scoring function with `@beta_async_tool` and defines it with `async def`. The ticket asks for `claude-opus-5-6` to keep preparing the next exercise while scoring runs.

Two separate things share a word here. An async function is a construct in the application's own code. Async tools are a Messages API feature that lets Claude keep working while a slow tool runs, and defining a tool function as async has no connection to it. The backend uses the SDK tool runner (beta), which executes tool calls automatically and doesn't support async tools, so Claude waits for each tool's result however the function is declared. Meeting the ticket's goal means adopting async tools in a loop that the team writes itself.